**The chart that doesn't show on a phone**

On the train, Devon opens Claude on his Android phone to look again at a sales chart Claude drew for him at the office. The chart doesn't appear, and he wonders whether his plan leaves it out.

His plan isn't the cause. The chart is a custom visual, one of the diagrams, charts and interactive visuals that Claude builds inline in its responses. Custom visuals are in beta and available to all Claude users on web and desktop, in both chat and Cowork. They do not render on Claude for iOS or Claude for Android.

To see and use the chart, Devon needs to be on Claude on the web or in the desktop app. A coworker with an iPhone would meet the same limit in Claude for iOS.